A cost estimator asks Claude to connect directly to the live ERP database so she can pull part costs for quotes. She worries that a refusal will leave her with nothing to take to the database administrator.

The custom-connector skill in the Claude for Manufacturing plugin covers this at Tier 4 of its access ladder, the read-only database view or replica. Direct access to the live production database is declined, but the skill tells Claude to supply a draft view definition in that same turn.

The draft is a `CREATE VIEW` statement over only the columns the scoped need requires, with a comment on each column naming the dataset field it maps to. It goes to the customer's DBA to review and own. The DBA, not Claude, creates the view and grants read access, in line with the plugin's pattern that a person performs the privileged action.